**What does a successful RBAC Group update response look like?**

*I'm writing a parser and want to see the actual field names.*

Here is the example HTTP 200 response from the Claude API's beta Update RBAC Group endpoint (`POST /v1/organizations/rbac_groups/{rbac_group_id}`):

```json
{
  "id": "rbac_group_012rppKaSVsmTo6NqRDXQXNF",
  "created_at": "2024-10-30T23:58:27.427722Z",
  "name": "Engineering",
  "role_ids": [
    "rbac_role_016J8xVtKpDq3Wy9ZmN2hR4s"
  ],
  "source_type": "direct",
  "type": "rbac_group",
  "updated_at": "2024-10-30T23:58:27.427722Z"
}
```

Seven fields appear: `id`, `created_at`, `name`, `role_ids`, `source_type`, `type` and `updated_at`. Note that `role_ids` is an array of IDs, `source_type` is `"direct"` in this example, and `type` is `"rbac_group"`. The endpoint serves Claude Enterprise organizations only and cannot modify groups with source type `"scim"` (provisioned by an identity provider).